Locating content in Box from Claude can be done by keyword, by metadata, by folder name or by folder ID. As their names indicate, `search_files_keyword` and `search_files_metadata` search for files, `search_folders_by_name` searches for folders, and `list_folder_content_by_folder_id` lists what a folder holds. All four tools are part of the Box connector in the Claude marketplace, subject to which tools an administrator makes available.